Someone at a restaurant-supply distributor is preparing captured ordering chats for a replay against Claude Fable 5.1. To keep things neat, he plans to shorten the system prompt, delete two tools the chats never called and strip stray whitespace from old messages. The aim is to learn whether the ordering agent loses earlier reasoning.

That tidying would spoil the test. Preserved thinking compares each `thinking` block against a prefix made of the `system` prompt, the `tools` and every earlier message, so any cleanup there is itself an edit. Those three parts must go to the Messages API exactly as production sent them.

Changes belong outside the compared prefix: adding the beta header `anthropic-beta: thinking-binding-controls-2026-08-01`, setting `block_binding` with `prefix_mismatch_behavior: "drop_block"`, and adjusting `max_tokens`, `stream`, `tool_choice` or the thinking configuration. None of those alters the verdict, and everything else stays as captured.